`ResponseValidation` is an option of the Anthropic C# SDK that, when `true`, checks upfront that a Claude API response is completely well-typed. It can be set on the client or on a single method call. Calling `Validate` on a response object performs the check by hand. In the code, `parameters` is a `MessageCreateParams`:

```csharp
// On the client
AnthropicClient client = new() { ResponseValidation = true };

// On a single method call
var message = await client
    .WithOptions(options => options with { ResponseValidation = true })
    .Messages.Create(parameters);

// On a response object
message.Validate();
```

Any one of the three is enough.